Uncached prompt content has to be read before a Claude API response can begin, and that reading time sits on top of a minimum delay that varies by model. Together they determine how soon a request, once sent, gets its very first token back. That token does not have to be readable text; if the response opens with thinking, the opening thinking token counts as the start. The measure covering this delay is called time to first token (TTFT).